**"Bundle Domain" and "network rule" in Claude Tag API messages**

"Bundle Domain" is the name that Claude Tag API error messages give to a domain entry, an entry in a Bundle that allows or blocks requests to hosts. An example is this message:

```text
the Bundle Domain is read-only
```

"Network rule" is a second name for a domain entry, and it appears in the messages of `credential_host_restricted`. The API is in beta and open to Claude Enterprise organizations only.